**Q: Our .NET app produces Word documents, and I'd love to have them proofread or translated automatically. Is there anything in the DevExpress Office & PDF File API plugin for Claude that helps with building that?**

The skill to look at is devexpress-office-file-api-ai-powered-extensions. It is meant for building .NET applications with the DevExpress AI-Powered Extensions for Office File API. The plugin's marketplace listing says these extensions add NLP-powered document processing capabilities, where NLP stands for natural language processing. It names proofreading, translation and text transformation for Word among them, so both of the tasks you mention appear in the skill's description.